Mei, a biology graduate student with a new Mac, wants Claude to try changes to her analysis scripts on a separate copy of the project. She has never set up developer tools and doesn't know whether her computer has what it needs.

The feature is **Worktree** in the Claude Desktop Code tab, which isolates a session in its own Git worktree, a separate copy of a project that is a Git repository. Session isolation requires Git. Most Macs include Git by default, and a single command in Terminal checks for it:

```bash
git --version
```

If the command prints a version number, Git is installed. Otherwise Git is available from https://git-scm.com/downloads. Should Mei run into Git errors, she can ask Claude in Cowork, the part of the Desktop app that handles longer agentic work, to help troubleshoot her setup.